**Claude Sonnet 5.5 and Claude Haiku 5.5: two prompt-injection pitfalls in tool loops**

Claude Sonnet 5.5 and Claude Haiku 5.5 can both ignore a user's words as a prompt injection if those words come in a system message after tool results. Claude Sonnet 5.5 has a second pitfall: it can treat the operator's own instructions and reminders the same way when they follow every tool result. For that reason, don't attach a turn-scoped reminder, meaning a system message with the beta setting `clear_at: "next_user_message"`, after each tool result on Claude Sonnet 5.5.